**Q: I have the Claude Agent SDK file checkpointing demo saved, the script that adds doc comments to a little utils file and then offers to undo them. How do I launch it, and how can I tell it worked?**

A: With the Claude Agent SDK installed, run the script from the same directory as the utility file (`utils.py` or `utils.ts`).

Python:

```bash
python try_checkpointing.py
```

TypeScript:

```bash
npx tsx try_checkpointing.ts
```

Open the utility file in your IDE or editor before starting. It updates in real time as the agent adds doc comments. The script then asks `Rewind to remove the doc comments? (y/n): `. Type `y` and it resumes the session and rewinds to the checkpoint, the state before your prompt, so you see the file revert to the original in the editor. Any other answer keeps the modified file.